**How a Claude Code mod learns what it is being asked to draw**

When Claude Code asks a mod's `ui.render` hook to draw, the JavaScript hook can find out where and for whom from the event `e`. The name of the render site (the spot being drawn) is in `e.component`. The app doing the drawing is given by `e.surface`. Data belonging to the site, such as the `maxColumns` value of the `BesidePrompt` site, arrives in `e.props`. To tell one pane from another, the hook reads the `id` used at opening time from `e.requestId`:

```javascript
if (e.requestId !== 'hello-tabs') return next(e)
```